**Q: We've rolled out a bunch of connectors, skills and plugins across our organization. Can the Claude API tell us how much each one gets used?**

Each of the three has its own analytics endpoint in the Claude API, and each reports on a given day. Get Connector Usage (`GET /v1/organizations/analytics/connectors`) returns usage per connector, and Get Skill Usage (`GET /v1/organizations/analytics/skills`) returns usage per skill. Both of those use cursor-based pagination.

For plugins, Get Plugin Usage (`GET /v1/organizations/analytics/plugins`) reports two things per plugin: installs and invocations. Its beta reference entry says it comes with pagination, without specifying the cursor-based kind that the connector and skill entries name.